Five kinds of transcription work are named as typical fits for Zoom AI Services Scribe. A single uploaded clip can be transcribed on request, and stored call archives can be processed as a batch. Webhooks can drive an ETL pipeline of transcripts, exported Zoom recordings can be transcribed again, and offline compliance or quality-assurance reviews can be served. This list of five high-level scenarios comes from `scribe`, a skill in the partner-built Zoom plugin that lives in Anthropic's anthropics/knowledge-work-plugins repository on GitHub.